Zoom requires a gap of 2 hours or more between the `iat` and `exp` values of a Meeting SDK JWT signature, yet a token that expires quickly is better for security. Both goals can be met by backdating: subtract 7200 seconds from the current time for `iat`, add 10 seconds for `exp`, and create the token right before use. The bot authentication reference of the Zoom plugin in Anthropic's knowledge-work-plugins repository presents this as its short-lived token best practice.

```javascript
const iat = Math.floor(Date.now() / 1000) - 7200;
const exp = Math.floor(Date.now() / 1000) + 10;
// exp - iat >= 2 hours (Zoom requirement)
```